Getting a workspace's Claude Tag data deleted by uninstalling the Claude app takes an extra first step on Slack Enterprise Grid: a Slack Org Owner or Org Admin has to take the workspace out of the org-wide installation, and the uninstall comes afterward. Anyone who wants the data preserved should not uninstall the workspace's own installation. The order matters when the Grid is connected to Claude and the workspace is also covered by an org-wide installation, because an uninstall alone might leave the data undeleted.